A moving company estimates truck sizes from customers' furniture lists. Its developer wants steady wording, so calls to Claude Haiku 4.5 on Claude API version `2023-06-01` set the sampling parameter `temperature` to 0.2. That worked until extended thinking (`"type": "enabled"`, where Claude thinks against a token budget) was added for large homes. Those requests now fail with a 400 error.

The full 0–1 range for `temperature` exists only on Claude Opus 4.6, Sonnet 4.6, Opus 4.5 and Haiku 4.5 when they aren't thinking. Once one of them thinks, 1 is the sole accepted value. Claude 4.7 and later models and Claude Mythos Preview also take only 1.

So the small-home path, with no thinking, can keep 0.2. The large-home path has to send `temperature` as 1 or leave it out.